A dental office manager notices that a receptionist's Tuesday shift was entered with the wrong end time. He wants it fixed without counting the hours twice.

The connector notes in Anthropic's small-business plugin explain the risk in Gusto's `record_time`: `on_existing` defaults to `add`. A correction needs `update` plus `shift_id`, or the hours land twice. On native tracking, `shift_id` is the shift's id under `shifts`. On third-party tracking it is the timesheet's top-level id, and the nested entry id is refused.

The required parameters are `company_uuid`, `company_member_uuid`, `shift_started_at`, `shift_ended_at` and `timezone`. The member id comes from `list_time_records` and is not an employee uuid. Both shift times must be ISO8601, in the past, and carry an explicit UTC offset. `timezone` must be an IANA name. On native tracking an `update` also requires `job_uuid`.